Dependencies and tools for a Claude Code cloud scheduled task are installed by a setup script, and caching of its result spares later sessions from executing it every time. That script is configured together with the amount of internet access a run gets and the variables supplied to Claude. All three belong to the task's cloud environment, chosen under **Cloud environment**, which appears beneath **Trigger** or in **Advanced settings > General**. These tasks were once named routines and are a research preview feature.